Finding out who a colleague is, where they work, what their work email is, or which manager they report to are directory lookups that Claude can make against UKG. Employment details, team rosters and org charts fall in the same group, and all of these questions are read-only. Within the UKG Anywhere plugin for Claude, they are answered by the UKG Directory skill, `ukg-directory-skill`.